The head of a back-office team at a Japanese bank spends much of each week on reviewing documents. Before meeting possible AI suppliers, she looks for one that reports concrete results of its own.

Nomura Research Institute (NRI), a launch partner of Anthropic's reseller program for the Claude Partner Network, gave such results in its statement on the program: "Valuing Claude's safety and performance since 2023, NRI has halved document review time, boosted development productivity with company-wide Claude Code adoption, and supported many clients."

Two outcomes are named there. One is document review time cut in half, and the other is higher development productivity from adopting Claude Code across the company. Both are NRI's own claims. NRI added that it will accelerate clients' business expansion through the program, under which it can sell Claude directly to customers.